A game studio's producer spots a rival title that feels stolen but cannot say what kind of legal problem it is. She can start the `infringement-triage` skill from the ip-legal plugin in Anthropic's claude-for-legal repository with no argument:

```
/ip-legal:infringement-triage
```

At the top, the skill has Claude ask "Which right are we triaging?" and list five options:

1. **Trademark**: confusion, dilution or false advertising
2. **Copyright**: substantial similarity, fair use, DMCA safe harbor
3. **Patent**: claim-chart first pass, literal read plus doctrine of equivalents
4. **Trade secret**: secrecy, reasonable measures, misappropriation
5. **Mixed / not sure**: the user describes the facts

The question comes first because each right has its own factors. The producer would pick the fifth option, and Claude is to help her sort the facts. The output is a triage for attorney review, not a finding of infringement.